Radio amateurs love abbreviations, and one operator wants a Rust helper that spells out the shorthand in his contact log. He knows he needs Anthropic's crate but is unsure what else belongs in the project. The Rust quickstart for the Claude API pairs the `anthropic` crate with Tokio, enabling the Tokio features `macros` and `rt-multi-thread`. Its entry point is an async `main` marked `#[tokio::main]`, which is where Tokio comes in.

```bash
cargo new claude-quickstart && cd claude-quickstart
cargo add anthropic
cargo add tokio --features macros,rt-multi-thread
```

The two feature names follow `--features`, separated by a comma. After that he replaces the contents of `src/main.rs` with his own program, which creates a client and sends the request to Claude. One more command starts it:

```bash
cargo run
```